# Forum thread: "Do I need an Anthropic SDK to reach Claude on Amazon Bedrock?"

**Question.** Our ops scripts are Python with Boto3, and our web app is PHP. What can each use on `bedrock-runtime`?

**Reply 1.** Boto3, AWS's Python SDK, works directly. Create `bedrock = boto3.client(service_name="bedrock-runtime")`, serialize the body yourself and pass the model separately:

```python
body = json.dumps({
    "max_tokens": 256,
    "messages": [{"role": "user", "content": "Hello, world"}],
    "anthropic_version": "bedrock-2023-05-31",
})
response = bedrock.invoke_model(body=body, modelId="global.anthropic.claude-opus-5-6")
content = json.loads(response.get("body").read()).get("content")
```

Claude Opus 5.6 is a Covered Model, so confirm that you meet its data retention requirement.

**Reply 2.** For PHP, Anthropic's SDK has `Anthropic\Bedrock\Client`. `Bedrock\Client::withCredentials(...)` takes `accessKeyId`, `secretAccessKey` and `securityToken`, which you can fill from `getenv('AWS_ACCESS_KEY_ID')`, `getenv('AWS_SECRET_ACCESS_KEY')` and `getenv('AWS_SESSION_TOKEN')`, plus `region: 'us-west-2'`. Then call `$client->messages->create(...)` with `maxTokens`, `messages` and `model`. For models numbered 4.6 or lower, stay on the last major SDK version before API version `2026-10-21`, since sending that version can produce a 400 error.

**Reply 3.** One-off checks need no code. The `ant` CLI accepts a bearer token, an alternative to AWS credentials:

```bash
AWS_BEARER_TOKEN_BEDROCK="your-bearer-token" ANTHROPIC_BEDROCK_REGION=us-west-2 \
  ant messages create --model us.anthropic.claude-opus-5-6 \
  --max-tokens 1024 --message '{role: user, content: "Hello!"}'
```

Watch your shell, though. `ANTHROPIC_API_KEY`, `ANTHROPIC_AUTH_TOKEN`, an `ant` profile, Workload Identity Federation variables and other clouds' settings all take precedence over the region and can send the call somewhere else, so keep them unset. Running `ant auth status` with the same region setting should show the `Bedrock` row as `(active)`.